**Q: I clicked "Start import" in Claude (legacy memory, Enterprise account) expecting to connect my old AI account. What am I supposed to do on this screen?**

The import works by copy and paste. In Claude's legacy memory experience, the import flow displays two things: the recommended export prompt and a text box. Send that prompt to your previous AI provider, which it asks to list your stored memories and context in a single code block. Copy the exported text, paste it into Claude's text box, and click "Add to memory" to submit it.

Claude then extracts key information and stores it as individual memory edits. Imports are available on the web and Claude Desktop and are experimental, so Claude may not always incorporate them successfully.